`s3.amazonaws.com`, the S3 service principal, receives one permission from the policy of a customer-held Enterprise Frontier Safeguards (EFS) bucket: `s3:PutObject` on `inventory/*` and `safeguards-data/inventory/*`. The statement `S3DeliversInventoryReports` grants it only when the source account is the bucket's account, the source ARN is the bucket, and the ACL gives the owner full control:

```hcl
Condition = {
  StringEquals = {
    "aws:SourceAccount" = local.account_id
    "s3:x-amz-acl"      = "bucket-owner-full-control"
  }
  ArnLike = { "aws:SourceArn" = local.bucket_arn }
}
```

Anthropic's `maintenance` role reads the delivered reports with `s3:GetObject`.